To shut down a Docker Compose host that is leaving a Claude Enterprise MCP tunnel, go to the install's deployment directory, halt the tunnel client and clear the containers:

```bash
docker compose stop tunnel-client && docker compose down
```

The host's schedule may still hold a daily renewal for this install, so take that entry out. Other projects from the same directory show up in `docker compose ls -a`. Each needs the same command again, with both `docker compose` calls followed by `-p <name>`.